WIF, short for Workload Identity Federation, lets a workload authenticate to the Claude API with short-lived tokens from an identity provider you already operate. Its setup procedure is written for one access path only: workloads that call the Claude API directly. Check the path before configuring anything. A workload that reaches Claude through a cloud platform's own endpoint uses that platform's credentials instead. For example, Claude Models on Google Cloud (Anthropic managed) uses Google Cloud credentials.